**Q: My understanding is that the lead-finder skill in Anthropic's Small Business plugin can still include a guessed email address, as long as it's labeled as a guess. Is that right?**

Yes. When an address is pattern-matched from other addresses at the same company, the lead-finder skill tells Claude to state its confidence as inferred and not verified instead of presenting it as fact. The skill's good example looks like this:

```
Contact: Dana Whitfield, Facilities Director
Route:   dana.whitfield@ridgelinepg.com
Confidence: inferred — pattern-matched from two other addresses at this
            company, not verified
```

The bad version shows the same address alone as `Contact: dana.whitfield@ridgelinepg.com`. The label has a practical use: the downstream outreach step treats inferred addresses differently, and it can only do that if the confidence level is honest.